`videoOption` and `audioOption` are parts of the `ZoomVideoSDKSessionContext` that the Zoom plugin's Video SDK Linux session-join example (anthropics/knowledge-work-plugins) configures for a headless bot. Local video is off, audio is connected, and the bot is unmuted. A virtual audio speaker is suggested for headless Linux, but that line ships commented out and should be enabled only after a `VirtualSpeaker` class has been implemented.

```cpp
session_context.videoOption.localVideoOn = false;  // Headless bot
session_context.audioOption.connect = true;
session_context.audioOption.mute = false;

// session_context.virtualAudioSpeaker = new VirtualSpeaker();
```